**The message `Ask your admin to turn on /big-bets`**

`Ask your admin to turn on /big-bets` is a message you may see in Claude Code on a Team plan. It concerns `/big-bets`, the public beta command that finds and ranks high-value jobs. The fix is to ask an Owner to turn on the **Big bets** toggle, which is found at **Organization settings > Claude Code** (https://claude.ai/admin-settings/claude-code).